**Q: New admin here. What's the recommended way to structure custom roles in Claude Enterprise?**

For most organizations, the recommended pattern is base plus additive roles. Begin with one base role, for example "Standard Access", holding the features that everyone should have, such as web search, memory, and projects. Give it to all members through an "All Users" group. Next, create small additive roles that each grant a specific capability, like a "Cowork Enabled" role whose only job is to add Cowork. When particular people need an extra feature, put them in an additional group that carries the additive role. The structure is flexible because permissions add up, so a base role and its add-ons combine without conflicting.